A training coordinator ran a workshop from a conference room computer and realized on the train home that he might still be signed in there. He doesn't need to go back to the building. The **Sessions** tab of the Claude for Government Account portal lists every browser and Claude application where he is currently signed in, and it lets him sign any of them out remotely. From a browser, he opens his agency's Claude for Government address followed by `/gateway`, signs in, and opens **Sessions**. He finds the row for the session he wants to end and selects **Sign out** on that row. Nothing he does in the Account portal affects any other user.